Visitors to a wine shop's website complain about the pause after they type their opening question to the pairing assistant. Follow-up replies bother nobody. A developer wonders whether sending less conversation data to the Claude API per call would fix it.

Message threads won't move this wait. A message thread lets each call after a conversation's first send only its new messages, so what it shortens is time to first token (TTFT, the delay before output begins) as the client sees it, on the second call and later ones. The opening question is a first call, with no earlier conversation to leave out. The same holds for any task made of one call, such as the shop's one-shot tasting-note generator.

For a user-visible first request after a quiet spell, pre-warming the prompt cache is the option to test. It is billed, so its cost belongs beside the seconds saved.